How stable is logging in through Claude? The founder of a resume-review startup asks because she is considering it as a main entrance for paying customers. The Claude sign-in button and the Linked billing button both belong to Claude Platform OAuth, which Anthropic classes as a Beta Service, meaning prerelease software. Two warnings come with that status. Endpoints, parameters and behavior can change during the beta, and the service might not be suitable for production use.

Her plan can account for both. The sign-in button is meant to sit next to the app's other sign-in options, so those stay on the page. Each button's `href` points to a route on her own back end (`/auth/claude` and `/claude/billing/link` in the samples), and her team should expect to revisit that code if the beta changes.